A platform engineer at an online tutoring company scripts his Google Cloud setup with gcloud. His encryption key is created, labeled and shared with Anthropic, and he wants to know whether the Claude side has to be clicked through by hand.

On Claude Platform he has two routes for customer-managed encryption keys (CMEK), the feature that protects workspace data with a key from his own Google Cloud KMS. He can add and attach the key in the Claude Console, on the Data retention page, or script that part with the Admin API.

A company using Claude Models on Google Cloud (Anthropic managed) follows the same console steps as Claude Platform. Two things differ beforehand: the person needs the `roles/claude.admin` IAM role instead of Organization Admin, and opens the Claude Console from Google Cloud.